The working capital roll-forwards in the 3-statement-model skill's formula reference (Anthropic's anthropics/financial-services repository) move accounts receivable (AR), inventory and accounts payable (AP) from prior to ending balances. Each has one plug, a balancing figure. Revenue and cost of goods sold (COGS) come from the income statement (IS).

```
Accounts Receivable
  Prior AR
  + Revenue (from IS)
  - Cash Collections (plug)
  = Ending AR

Inventory
  Prior Inventory
  + Purchases (plug)
  - COGS (from IS)
  = Ending Inventory

Accounts Payable
  Prior AP
  + Purchases (from Inventory calc)
  - Cash Payments (plug)
  = Ending AP
```